**Q.** A colleague told me that the organization on an `ant` CLI profile is locked forever once you pick it in the browser, and that I'd have to wipe everything with `ant auth logout --all`. True?

**A.** Not true. A profile does keep its Claude Console organization for later sign-ins, but you can change it without clearing every profile. Write the `organization_id` key, then sign in again under that profile:

```bash
ant profile set organization_id <organization-id> --profile work
ant auth login --profile work
```

`ant profile set` also accepts `scope` and `client_id` as writable keys, along with `workspace_id`, `base_url` and `console_url`. If you need both organizations, sign in to the second one under a new profile instead.